Beatriz teaches at a language school that uses a Claude Team plan. A colleague who left had set up two projects: a curriculum project shared with the whole organization, and an exam-prep project shared with only Beatriz and one other teacher. She wants to find both.

Shared projects remain reachable after their creator is removed from a Claude Team or Enterprise organization. The curriculum project appears under the "Team" tab, where remaining members can view or edit it depending on their permissions. The exam-prep project appears under the "Shared with me" tab, only for the two teachers it was shared with. The new version of projects (beta) behaves differently: those projects stay with the removed user's account, and other members can't open them.